**I use thinking together with MCP tools. Someone told me pinning is only a nicety. True?**

It can be the difference between a working request and a failed one. With Claude's MCP connector (beta, Messages API), a remote MCP server may change its tools whenever it likes. If the tool list is unpinned and it changes, your next request can fail the prefix check on thinking blocks, and the API answers with a 400 error.

Pinning fixes the list Claude receives, so server-side edits don't reach a conversation in progress. It requires the `mcp-client-2026-09-15` or `mcp-client-2026-11-21` beta header; pick one that your platform accepts. Either send the assistant message back unchanged under the same header, or copy the recorded `tools` into the server's `mcp_toolset`.